# Design note: where detailed standards belong in Claude

**Question.** A user wants Claude's branded material to use the right logo files, color codes, approved fonts and layout templates. Should this go in custom instructions or in a skill?

**What custom instructions are for.** They record general preferences about how Claude works with a person, for instance "ask clarifying questions before starting" or "keep explanations concise". Their reach is universal: they affect everything Claude does for that user. Detailed brand material placed there would clutter them.

**What skills are for.** A skill is a package tied to a certain type of work, and it activates only when relevant. It has room for far more detail, such as extensive instructions, complete reference libraries and detailed frameworks. The same reasoning sends the rule "When creating financial models, use this validation framework" to a skill, since only modeling work needs it.

**Decision.** Build a brand compliance skill that bundles the logos, colors, fonts and templates. This is a case where quality depends on specific materials, meaning examples, templates, domain knowledge or assets. Other work in that category includes technical documentation, where a skill references notation guides and uses diagram templates, and legal contracts, where a skill applies clause libraries and approval checklists.

**Expected benefit.** Because a skill holds reference libraries, validation frameworks, quality standards and proven methodologies together, it can yield output of a quality that is hard to reach by prompting alone. Reaching the same result in chat would take long explanations and several rounds of prompts.

**Prerequisite.** Code execution and file creation must be on. Skills are included on Free, Pro, Max, Ultra, Team and Enterprise plans.